**The Files API is marked stable. Does that make it HIPAA eligible too?**

*I'm new to Claude Platform and took "stable" to mean a feature had cleared every category.*

Those are two separate labels. The Files API, the feature for uploading a file once and referring to it later by `file_id`, has stable status on the Claude API, Claude Platform on AWS, Claude Models on Google Cloud (Anthropic managed), and Microsoft Foundry (hosted on Anthropic). Its HIPAA status, however, is "Not eligible," and that status applies to the `/v1/files` endpoint.

HIPAA is one of two data handling items reported for the feature. The other is zero data retention (ZDR), and the Files API is not eligible for that either: files are retained until explicitly deleted or until they reach their configured expiration.